**I asked Claude about my spending using my linked accounts in Personal Finance. I figured account numbers like balances get hidden automatically if I share the chat. True?**

That belief is mistaken. If Claude used your linked accounts in Personal Finance during a chat, a shared snapshot of that chat displays your messages and Claude's responses, and any figures from your accounts that appear in them are visible too. The snapshot can also show a chart or an artifact that Claude produced, with those figures in it.

Before sharing such a chat, check Claude's replies and any charts or artifacts for amounts that you'd rather not show to whoever views the snapshot.